**An Inference hooks file frame showed a file name we'd seen before, but with a different size and different labels. How come?**

A replacement upload is one explanation. When an upload replaces a stored file, `file_name` is the stored file's name, while the rest of the `file` object (`media_type`, `size_bytes`, `sensitivity_labels`, and `content`) describes the new file.

You can't confirm that from the request, though. Nothing in the frame distinguishes a replacement from a new upload, and the caller can choose a file name anyway. So don't reuse an earlier verdict just because the name matches. Evaluate what this frame holds and return a fresh allow or deny. File frames are sent to Claude Enterprise organizations with **Check files** on, as part of file checks, which are in beta.